**Scanning code alongside Claude Code**

Customers who want code scanning alongside Claude Code sometimes turn to BlackDuck, a tool that has drawn mixed feedback regarding false positives and cost. Anyone hoping Claude Code will soon cover this need itself should know the current status: the roadmap does not include public code filtering or attribution capabilities, though Anthropic has said it is looking into solutions.